The read-only guarantee in the fictional example ONCALL.md of Anthropic's oncall-kit states that the agent never changes the state of any monitored system and that humans perform all mitigation. Its only outputs are channel messages; entries in `lessons.md`, `paging-log.md` and `eval/shadow-log.md`; updates to the opted-in "Checkout weather" canvas; proposed diffs as PRs; and pages. Alert-rule proposals take the form of paste-ready Grafana alert-rule YAML, with the default install mode "human installs," which keeps the kit fully read-only.